Unlinking a customer from your side, billing with a credential scoped to that customer, and renewing that credential each rely on a value from the Linked billing (beta) code exchange. For the first, save `connection_id` in the customer's record. For the second, there is `access_token`, which is separate from your service account's token, works for up to 1 hour and can bill no one else. Renewal uses `refresh_token`, returned only when `offline_access` was requested. Store the two tokens as secrets, and don't expect the name of the linked organization, which the response omits.